**Removing access through the Grants section**

The Grants section, on the Models tab of a custom role in Claude Enterprise, holds a checkbox for each grant (a program that Anthropic issued to the organization). Clearing a grant's box and saving removes the access that the role gave. Changing these boxes takes an Owner or Primary Owner. When only one person should lose access, take that person out of the role's groups instead.